**Confirming the feedback survey override across a Claude Code fleet**

An administrator who has set `CLAUDE_CODE_ENABLE_FEEDBACK_SURVEY_FOR_OTEL` can verify from OpenTelemetry data that the override is applied fleet-wide. Look at `claude_code.feedback_survey` events whose `survey_type` is `"session"`, and filter for a Boolean `true` rather than the string `"true"`, because Claude Code sends this value as a Boolean. The attribute to filter on is `enabled_via_override`.